**Q: Pin the Zoom Video SDK version on Android, or let it float to the latest?**

Pin it. The Android versioning reference in the partner-built Zoom plugin for Claude (GitHub repository anthropics/knowledge-work-plugins) warns that methods get added and renamed across Zoom Video SDK releases. Its compatibility note reads: "Expect method additions/renames across releases; pin SDK version per release train." Pinning means fixing the SDK at one chosen version, and the advice is to do so for each release train. A call written for one SDK release may refer to a method that carries a different name in another release. The reference itself is based on the package `zoom-video-sdk-android-2.5.0.zip`.